**Quick cheat sheet for `/code-review` targets? I need single commit, recent commits, branch vs. branch.**

Here's what to type at the Claude Code prompt for the common cases:

```text
/code-review HEAD~15..HEAD
/code-review main...my-feature
/code-review abc1234^..abc1234
/code-review 1234
/code-review src/auth
```

The first line reviews your last 15 commits. The second compares one branch against another; note the three dots. The third reviews a single commit, with `abc1234` standing in for the commit's hash. The fourth reviews a pull request by its number, and the last points the review at a file or directory path. Plain `/code-review` with no target covers your current branch and uncommitted changes. With `ultra`, Claude Code reads target text differently.